Ethereum, Base, Arbitrum, Optimism, Polygon and others are named in TRES Finance GraphQL calls by Platform enum values; a non-exhaustive list is `ETHEREUM`, `BASE`, `ARBITRUM`, `OPTIMISM`, `POLYGON`, `AVAX`, `AVALANCHE_P_CHAIN` and `MANTRA`. Filtering asset balances by ID needs a list of strings, since `id_In` on `assetBalance` expects `[String]` rather than `[ID]`. Both points are recorded as schema facts in tres-recon-gaps, a skill of the TRES Finance plugin, whose query declares the variable this way:

```graphql
query GetAssetBalancesWithFiat($ids: [String], $limit: Int, $currency: String)
```